**How a sampling request with tools travels between MCP server and client**

While processing a client request such as `tools/call`, an MCP server may need a generation from the client's language model, with tools available. In protocol version `2026-07-28` the server answers with an `InputRequiredResult` and places its `sampling/createMessage` request in the `inputRequests` field. The model's answer returns when the client sends its request again, this time with the result inside `inputResponses`. The client must have declared the `sampling.tools` capability beforehand. Sampling has been deprecated as of `2026-07-28`: it SHOULD NOT be adopted by new implementations, and existing ones SHOULD move to LLM provider APIs.